A geometry figure crowded with circles or tangencies can be simplified by a transformation about a well-chosen center that sends circles through that center to lines and makes tangencies simpler. Ratios can be converted into equalities using the fact that PA·PB stays constant over all lines through a point P that cut a given circle at A and B. The math-olympiad plugin's solver heuristics, in Anthropic's claude-plugins-official repository, list these techniques as inversion and power of a point.